**Q: Which Claude model for generating eval test cases? Same one I use in production?**

It doesn't need to be. When you have Claude generate an evaluation dataset automatically, a faster model such as Haiku makes sense, according to the Claude Academy course "Claude with Google Cloud's Vertex AI". The reasoning is that this step creates test data, not production output. An evaluation dataset is the set of inputs you feed into a prompt to check its performance. In the course's example those inputs are short task descriptions, such as "Write a JSON configuration for an AWS Lambda function". The recommendation concerns the model that writes these test inputs.